**Viator in the Claude Marketplace: An Overview**

Viator is an app listed in the Claude marketplace on claude.com. Its listing carries the tagline "Book travel experiences around the world" and presents the app as a way to discover and book things to do. The material it searches is Viator's own catalog of tours, attractions and experiences, and the search is conducted in natural language, meaning that the user writes an ordinary request in everyday words.

A search begins with two pieces of information from the user: where they are going and what they are interested in. Viator's listing says that the app then helps the user explore relevant options quickly and clearly. A first request can be broad, and the listing gives "things to do in Paris" as its example. Four kinds of criteria are available for narrowing the results:

- destination
- dates
- price range
- categories

Applying these criteria takes the user from the general idea to options that fit their plans and budget.

The listing also makes a claim about how results are presented. According to Viator, each result concentrates on practical details, and the stated purpose is comparison: a user can weigh one experience against another without jumping between pages or tabs. Taken together, the listing describes a sequence that runs from a plain-language request, through narrowing, to a comparison of the tours, attractions and experiences that remain.